"Building with Claude on Google Cloud" is the title of a session at Code w/ Claude 2026. Its listing on claude.com describes it as "A live build from zero to deployed in thirty minutes." The format is therefore a live demonstration, in which the work starts with nothing built and ends with a deployed application, all within the stated half hour.